**Can Claude make a real web page from screenshots and a description, or does it only write text?**

I keep hearing it "codes", but I have pictures of sites I like and no idea how to turn them into anything.

**Answer:** It can make the page. Claude uses two abilities together here: vision, which lets it read the images you upload, and coding, which lets it write the interface. Your written description and your images become a working web interface. A portfolio site is a good example. Give Claude your resume and past projects along with the design images, and it can produce a portfolio that reflects both your professional narrative and the design style you prefer.